**Why a bootstrap token lifetime or polling interval gets limited**

A token lifetime under 5 minutes or over 30 days falls outside the range Claude Desktop allows, because the app holds the lifetime a bootstrap server returns within those two bounds. Polling is bounded as well, at no less than 1 second and no more than 30 seconds between requests, and a grant times out once 5 minutes have passed. These values apply when the bootstrap server, the HTTPS endpoint that supplies each user's configuration, runs as the authorization server in device-code mode.